**A prefilled $50 USD and no way to skip the limit**

If a person linking to a Linked billing app (Claude Platform OAuth, beta) finds $50 USD already entered as the monthly amount and can't proceed uncapped, the app isn't live: it is in testing, under review, or not approved. A blank amount next to a **Continue without a limit** option is what customers of a live app get instead. Both views are the same screen, the approval page, which adjusts to the app's status.